`WebFetch` permission rules in Claude Code apply to the pages that the built-in `web-fetch` subagent fetches, and so do `PreToolUse` and `PostToolUse` hooks that match `WebFetch`. CLAUDE.md instructions are different. The subagent starts without your CLAUDE.md files, including your organization's managed one, so instructions there about which pages to fetch don't reach it. Restrict fetches with `WebFetch` permission rules instead.